# Questions admins ask about Claude for M365 bootstrap skills

These answers cover the Claude Office add-ins on Bedrock, Vertex AI, Foundry or an LLM gateway, where a bootstrap endpoint returns admin-provisioned skills in a `skills` array.

**We have 300 skills. Can we raise the limit?**
No setting does that. Only the first 200 names, in array order, are kept; uploaded and built-in skills are counted apart. Lead with the most important skills, and split the catalog by app: the `X-Claude-User-Agent` header of each bootstrap call starts with `claude-word`, `claude-excel`, `claude-powerpoint` or `claude-outlook`, so each app can get its own list.

**If one skill fails, does number 201 move up?**
It doesn't. A failed skill is never replaced by a later one.

**Are failures retried?**
The skills-refresh call that a user triggers, for example with New chat, is retried up to three times when the endpoint is unreachable or returns 5xx, 408, 425 or 429. A skill file download is not retried. The pane continues with any copy it had until a later load succeeds, but the copy is in memory only and is lost if the pane reloads while the file still fails.

**How do we learn which skill failed?**
Select + at the bottom of the chat pane, then Skills. A note names up to three failed skills and gives the number of others, omitting those that still have an earlier copy. The OpenTelemetry collector gets one `Bootstrap skill failed to load` warning per failure, without the skill's name. Its `reason` comes from a fixed set of values; earlier add-in versions put the error text there.

**Can a refresh call deliver a new token?**
No. The add-in reads only `skills` from a user-triggered call and applies no token or other setting, so keep earlier tokens valid until they expire.